`bundle_credential` is the `type` of the object returned when you create a Claude Tag Bundle credential with the Claude Tag API (beta, Claude Enterprise organizations only). The secret is absent: for a `bearer` credential, `auth` shows just the type and header names. Later requests need the `id`, which begins with `apc_`.

```json
{
  "type": "bundle_credential",
  "id": "apc_01SvpyRQK3nN6eH9uhRA7n1q",
  "bundle_id": "capp_011CZkZjLP1cWxj5EtMmdgbq",
  "display_name": "Billing API",
  "allowed_hosts": ["billing.example.com"],
  "path_prefixes": [],
  "auth": {
    "type": "bearer",
    "headers": [{ "name": "Authorization" }]
  },
  "read_only": false,
  "last_used_at": null,
  "created_at": "2026-12-10T09:30:12Z",
  "updated_at": "2026-12-10T09:30:12Z"
}
```